The EasyPost plugin for Claude, which links a user's EasyPost shipping account to Claude, includes tools for insurance, claims and refunds. For insurance it lists `insure_shipment` and `insurances`. For claims it lists `claims`, `create_claim` and `cancel_claim`, along with `create_claim_message` and `list_claim_messages`. The refund tool is `create_refund`. Adding insurance charges the payment method on the EasyPost account.